A serving infrastructure update is the first suspect when a Claude model ID that had been stable begins to behave unexpectedly. The term covers changes to components around the model, such as the request router, safety classifiers and sampling logic. It is the most likely cause because the alternative is ruled out by how IDs work: Anthropic keeps the weights fixed for a given model ID and releases updated versions under new IDs.